A grant writer moved to a new laptop and finds that Claude ignores the standing directions she wrote for her foundation-proposal project. Her documents also appear in a folder that she didn't create. She had imported an export file from her old device into Claude Desktop on third-party (3P) and confirmed that the file was hers.

Nothing is broken. After a confirmed import from another device, Claude uses project instructions only after the user accepts them, so she needs to accept the instructions for that project before Claude follows them. The unfamiliar folder is expected too: the import copies project files into a new folder for each project. The import feature itself is available when the administrator turns on `enabled` under `claudeAiImport`.